Palo Alto Networks was pioneering an AI post-processing system built on Claude when its case study was written. The system improves code quality and security in CI/CD (continuous integration and continuous delivery). It automatically improves variable names, adds code comments for readability and generates unit tests, and the case study says it does so while maintaining the company's rigorous security standards.